**Where response time comes from on Claude Haiku 5.5**

Among the current Claude models, Claude Haiku 5.5 (`claude-haiku-5-5`) carries the comparative latency rating "Fastest", ahead of Claude Sonnet 5.6 ("Fast") and of Claude Opus 5.6 and Claude Fable 5.2 (both "Moderate"). The rating is relative to that lineup. How long a particular request takes depends on three things: the length of the prompt, the length of the output, and the thinking effort.

The third factor deserves attention because Claude Haiku 5.5 ships with adaptive thinking turned on. Under adaptive thinking, the decision about when to think, and for how long, rests with the model. This differs from extended thinking, the manual `budget_tokens` mode of earlier models. The developer's influence on Claude Haiku 5.5 runs through the `effort` parameter, which steers how deep the thinking goes. On the Claude API, `effort` defaults to `medium` for this model.

Four levers are available to anyone who wants Claude to answer sooner:

1. **Model.** Choose one whose speed suits the task. Claude Haiku 5.5 is built for latency-sensitive work such as routing and subagent tasks.
2. **Effort level.** Choose an `effort` level deliberately, since thinking effort affects latency.
3. **Prompt.** Shape it with its length and the length of the answer in mind.
4. **Streaming.** Stream the output so that it arrives as it is produced.

Consider a chat widget that suggests a help article while a customer waits. Selecting Claude Haiku 5.5 uses only the first lever, and its developer still has `effort`, the prompt, and streaming to work with.